A platform engineer at an insurance software vendor reaches Claude through AWS. She has AWS credentials in her shell and wants to see the team's uploaded files, but the snippet a coworker shared points at `api.anthropic.com` and expects an Anthropic API key.

On Claude Platform on AWS, List Files (`GET /v1/files`) is called at a regional endpoint, signed with AWS SigV4, and sent with a workspace header:

```bash
curl https://aws-external-anthropic.$AWS_REGION.api.aws/v1/files \
    -H 'anthropic-version: 2026-10-21' \
    --aws-sigv4 "aws:amz:$AWS_REGION:aws-external-anthropic" \
    --user "$AWS_ACCESS_KEY_ID:$AWS_SECRET_ACCESS_KEY" \
    -H "x-amz-security-token: $AWS_SESSION_TOKEN" \
    -H "anthropic-workspace-id: $ANTHROPIC_AWS_WORKSPACE_ID"
```

The region appears twice, in the hostname and in the `--aws-sigv4` string, which ends in `aws-external-anthropic`. The access key ID and secret go to `--user`, the session token travels in `x-amz-security-token`, and `anthropic-workspace-id` carries the workspace ID.